When his institute announces new AI tools, a research assistant who handles routine data cleanup starts to worry about his job. Anthropic put this common concern, that AI will shrink research teams, to Professor Sarah Kummerfeld, Chief Scientific Officer of the Garvan Institute of Medical Research, which adopted Claude across research, operations and administration. Her reply concerned Garvan's own staff: "I don't see our workforce shrinking." She did expect change, though, in the nature of the work. Menial tasks can be handled by AI agents, she said, and those roles will shift into much more high-level thinking roles. This was her expectation for Garvan at the time of the interview.